**Do not bind-mount `secrets.json` alone**

`secrets.json`, the file in which the MCP Inspector Docker container stores secrets, should not be bind-mounted into the container on its own. A single-file mount has two problems: it isn't recognized as durable, and the file can't be replaced atomically. To persist secrets, mount a volume on the whole `/home/node/.mcp-inspector` directory, for example `-v mcp-inspector-data:/home/node/.mcp-inspector`, and supply a key, because the file is plaintext without one.